**I've opened the MCP Apps basic-host in my browser. What am I supposed to do there, and what does it let me check?**

The basic-host is the development test host from the `modelcontextprotocol/ext-apps` repository, and at `http://localhost:8080` it shows a simple interface for selecting a tool and calling it. Pick the tool that your MCP App server registered, such as `get-time`, and call it. The host then fetches the UI resource, which is the HTML your server serves for that tool, and renders it in a sandboxed iframe.

From there you can interact with the app directly and verify that tool calls work correctly. For a server-time app, that means clicking its Get Server Time button and confirming that the displayed time updates.